**Q: What class do I get back from `.with_raw_response` in the Anthropic Python SDK? My notes say `LegacyAPIResponse` whether the client is sync or async.**

Your notes describe 0.x, where `.with_raw_response` did return `LegacyAPIResponse` for both clients. In v1 of the Anthropic Python SDK the class depends on the client: the sync client returns `APIResponse` and the async client returns `AsyncAPIResponse`. These are the same classes that `.with_streaming_response` already used, so both access styles now share one pair of response types.

Two behaviours change along with the class. Reading the response on the async client is now asynchronous, so `parse()`, `read()`, `text()` and `json()` need `await`. On both clients, `.text` and `.content` became the methods `text()` and `read()`.